At a pet-sitting marketplace, the booking chatbot's backup behavior was moved from hand-written code to the Claude API itself, using a list that the team wrote out. A teammate now wants to drop the list and take the platform's default setting, changing nothing else in the request.

One more thing may have to change. Server-side `fallbacks`, a beta on the first-party Claude API, comes in two forms, and the beta value depends on the form. The array form works with either `server-side-fallback-2026-07-01` or `server-side-fallback-2026-06-01`. The `"default"` form requires `server-side-fallback-2026-07-01`.

If the chatbot currently sends the June value with its array, switching to `"default"` means updating the header as well:

```
anthropic-beta: server-side-fallback-2026-07-01
```

That July value covers both forms, so the team can keep it while comparing them.